A business intelligence lead at a hotel chain hears that a Claude add-on for Apache Airflow comes with more than twenty separate abilities. He worries that his staff will have to memorize a name for each one before they can get any work done.

They will not need to. The marketplace listing for the Astronomer Data Agents plugin explains how its 22+ specialized skills are used: "Skills are invoked automatically based on your prompts, or you can trigger them directly." That gives two routes. On the automatic route, a person describes the task in ordinary words and the prompt determines which skill is invoked. On the direct route, a person who knows which skill they want triggers it themselves.

His staff can start with the automatic route, using a prompt from the listing such as "Trace where the orders_fact table gets its data from".